**Q: The tutorial I'm following starts with `/plugin marketplace add anthropics/claude-code`. Should I run that first so I can get plugins?**

Skip that step. It adds the `claude-code-plugins` marketplace in the `anthropics/claude-code` repository, and that marketplace is deprecated. To add a plugin to Claude Code, install it from the official marketplace in your shell instead:

```
claude plugin install <plugin>@claude-plugins-official
```

Replace `<plugin>` with the name the tutorial wants, for example `commit-commands`. Claude Code adds `claude-plugins-official` on its own the first time you start an interactive terminal session, unless a managed policy or the `CLAUDE_CODE_DISABLE_OFFICIAL_MARKETPLACE_AUTOINSTALL` variable blocks it.